Thinking of a lookup and its answer as one unit, the developer of a fishing charter assistant appends the forecast directly beneath Claude's call, inside the same message.

The Claude Messages API separates the two by role. Claude's call is a `tool_use` block, and it lives in the `assistant` message. The function's output is a `tool_result` block, and it lives in the `user` message that comes next. The fix is to move the forecast into its own message:

```json
[
  {
    "role": "assistant",
    "content": [
      { "type": "thinking", "thinking": "", "signature": "EosnCkYICxIMMb3L" },
      { "type": "tool_use", "id": "toolu_01T1x1fJ34qAmk2tNTrN7Up6",
        "name": "get_weather", "input": { "city": "San Francisco" } }
    ]
  },
  {
    "role": "user",
    "content": [
      { "type": "tool_result", "tool_use_id": "toolu_01T1x1fJ34qAmk2tNTrN7Up6",
        "content": "Morning fog, then sun. High of 64°F, wind 15 mph." }
    ]
  }
]
```

Both messages follow the customer's original question in `messages`.